**Finding when an RBAC Role was created or last updated**

The creation time and the last update time of an RBAC (role-based access control) Role are both available through the Anthropic Terraform provider, in public beta, as RFC 3339 datetime strings. They appear as `created_at` and `updated_at`, alongside three more read-only attributes, `display_name`, `id` and `source`, for a total of five per role. These attributes belong to each entry in the `items` list of the data source `anthropic_beta_rbac_roles`.